At a nonprofit, program coordinator Alice can't give her new Claude project a value for the grant code label, yet older projects still show theirs. She asks the administrator, Ben, whether something is broken.

Ben checks the Compliance API activity feed. The label is a tag key for Claude projects, and changes to it are recorded under one type:

```
GET /v1/compliance/activities?activity_types[]=claude_project_tag_key_updated
```

He finds an activity whose `action` is `archived`. That matches what Alice sees: an archived key can no longer be given a new value on a project, while projects keep the value they have. Existing grant codes therefore remain in place.

If the key is brought back, the feed shows another `claude_project_tag_key_updated` activity with the action `unarchived`, meaning the archived key is active again. Ben matches the records by `claude_project_tag_key_id`.